Clients of an interior-design chat often leave mid-conversation to measure a wall. The same app also hands furniture searches to a helper agent that can run for ten minutes or more. To keep the stored conversation alive, the developer fires dummy requests on a timer.

These are typical cases for the 1-hour duration of prompt caching, which stores a prompt prefix on the Claude API for reuse. The default lifetime is 5 minutes, and the longer one, at additional cost, suits:

- an agentic side-agent that takes longer than 5 minutes
- a long stored chat whose user might not respond within 5 minutes
- latency-sensitive work whose follow-up prompts might be sent beyond 5 minutes

The Messages API setting is `"cache_control": {"type": "ephemeral", "ttl": "1h"}`. A prompt sent more often than every 5 minutes should remain on the 5-minute cache, which refreshes at no additional charge.